During a spell of API overload, a music label's mastering assistant stalls for under a minute, then exits and kills an audio job that was in progress. The developer built it on Anthropic's Python tutorial for async tools, which run slow calls in the background through the Claude Messages API, and wonders what decided the timing.

The tutorial's client retries a failed request up to 10 times, where the SDK's default is 2:

```python
client = anthropic.Anthropic(max_retries=10)
```

Those retries usually take under a minute, or longer if the API says how long to wait. If the last retry fails too, or the SDK doesn't retry that error at all, the loop ends and the program's cleanup step stops the running work. For jobs that have to outlast this, the application catches overload and connection errors and resends the request while calls are running, with a delay and a limit.